`GitHub:create_issue` is the correct way for an Agent Skill to refer to the `create_issue` tool on the MCP (Model Context Protocol) server named `GitHub`. It follows the fully qualified format `ServerName:tool_name`: the server name, a colon, then the tool name. A Skill that uses MCP tools should always write them in this form, because it avoids "tool not found" errors. In the Skill's instructions for Claude, the reference looks like this:

```markdown
Use the GitHub:create_issue tool to create issues.
```